Initialise mode in Anthropic's `/ip-legal:portfolio` skill (claude-for-legal repository) has two fallbacks for when no IP management system is connected. If a spreadsheet or export is available, the skill tells Claude to ask the user to share it, import what is present, and flag any asset missing a registration or grant date as `unknown` for deadline computation. If nothing is at hand, Claude is told to walk through the assets interactively, covering type, jurisdiction, number, key dates and owner.